**Who founded Kindora, and when?**

Justin Steele and Karibu Nyaggah started building Kindora in April 2025. Anthropic's Kindora case study describes Nyaggah as Steele's co-founder and a business school classmate of 25 years. The company came out of demand for a funder-matching prototype that Steele had built for his own nonprofit, Outdoorithm Collective. The approach worked well enough that other nonprofit leaders started asking Steele to run matches for them, and he realized it could be a product for small and mid-sized nonprofits. The two co-founders hired a developer to help move the prototype toward a real product.